Claude Code v2.1.234 removed a teammate key whose scope was the global config file `~/.claude.json`. That key was `teammateDefaultModel`. The way agent team teammates display is a separate matter, and it is still configurable through `teammateMode`. This display key is accepted in `~/.claude/settings.json`, `.claude/settings.json`, `.claude/settings.local.json` and the managed settings that an organization deploys.